For working offline, an nf-core pipeline can be fetched with `nf-core download <pipeline> -r <version>`. That command is one of the remedies for a failed container pull; the others are confirming that the network connection works and switching from Docker to Singularity with `-profile singularity`. The advice is listed among the pipeline failures in the troubleshooting reference of the nextflow-development skill, which Anthropic publishes in its bio-research plugin.